A university lecturer who teaches product design wants to show students a talk summary that opens with the human cost of a problem and only then mentions the software. He is looking for a real example from healthcare.

The Code with Claude session description for Sumeet Doshi of HaemoLink fits that need. Its first sentence states the stakes: "Every minute a doctor can't find blood a life is at risk." The description then said that Doshi would share how he went from seeing this crisis to shipping HaemoLink, a mobile app.

The lecturer can walk students through the order. The problem comes first, measured in minutes and lives. The promised story follows, running from witnessing the crisis to shipping an app. The description also stated that HaemoLink was in active pilot with doctors and that Doshi built it completely solo, with Claude as his build partner.